**Self-hosted Microsoft 365 MCP server**

A Microsoft 365 server that an organization hosts, at any remote address, gets prompt-free read-only tools in the Claude tab of Claude Desktop on 3P 20.12914.0 or later. Its `managedMcpServers` entry needs `transport` set to `http` and a `name` of `Microsoft 365`, `microsoft-365`, `microsoft_365`, or `m365`, in any letter case.

```json
"name": "m365",
"transport": "http"
```

Up to 23 read-only tools of Anthropic's Microsoft 365 server are covered when they have no policy entry, among them `outlook_email_search`, `sharepoint_search`, `chat_message_search`, and `read_resource`. If the server uses one account for everyone, Claude can read anything that account can.